**Can my health check just poll the bucket status from the Admin API?**

*Monitoring an Amazon S3 bucket used for Enterprise Frontier Safeguards (EFS, beta). Python SDK:*

```python
client = anthropic.Anthropic()

storage = client.beta.organization.external_storage.retrieve(
    "estrg_01SDCCSbTxrXDpWc1phhtcfK"
)

print(f"status: {storage.status.type}")
```

Use it as one signal, never the only one. An inconclusive daily check leaves the status unchanged even if the bucket has stopped working. Don't wait for a failure email either.

Watch the bucket itself: while you send requests, new objects should arrive under `slab/` or `safeguards-data/slab/`. One case needs care. If you selected the storage destination for the workspace in the last few hours and nothing has arrived yet, the change might not have taken effect.